An organization that has both classic projects and projects in the new projects experience needs two analytics calls, not one, to gather claude.ai project IDs of both kinds for the project tag endpoints (beta). The prerequisites are shared: the `read:analytics` scope, with the Claude Enterprise Analytics API turned on. The ID field is shared too, `project_id`. Only the operation differs, with `GET /v1/organizations/analytics/projects` covering the new projects experience and Get Chat Project Usage covering classic projects.